**Computer use and unrequested changes on Claude Sonnet 5.6**

*Hey! We're prototyping a computer use agent on Claude Sonnet 5.6, and I care a lot about it not making edits nobody asked for. Does Anthropic have anything written for this exact model?*

Yes. "Prompting Claude Sonnet 5.6" is the model's own guide, and computer use and unrequested changes are both among its topics. An agent project will also draw on its coverage of research and long agent tasks and of progress updates and reports. The guide further addresses effort, reducing thinking, system prompt rules, formatting instructions, and safeguard refusals. Read it first, and then move on to the general techniques in Anthropic's "Prompting best practices" guide.